**Q: Someone asked a quick question in our channel, untagged, and Claude Tag just answered it. When does it do that?**

Under the default **Respond automatically** option, Claude Tag may reply on its own when two conditions hold. It already has the answer, from the channel's history or from its memory, and the answer fits in one message. The reply goes in a thread under the message, and replies of this kind carry the plain name **Claude**.

Claude may do this, but it isn't certain to, and doing nothing is the usual outcome for a channel message. If you need the question answered, include `@Claude` in it, which guarantees a reply.